Amara does payroll analysis and has had Claude write a query for her, but reading the statement doesn't tell her whether it returns the right rows. She has been squinting at it line by line.

Running it against the database is the test that the Claude Cookbook guide "Text to SQL with Claude" (September 23, 2024) applies to SQL that `claude-sonnet-5-5` generates through the Claude API. The guide's Python helper `run_sql(sql)` opens the SQLite file, passes the query to pandas with `pd.read_sql_query`, closes the connection and returns the result.

```python
import sqlite3
import pandas as pd
from IPython.display import display

DATABASE_PATH = "data/data.db"

def run_sql(sql):
    conn = sqlite3.connect(DATABASE_PATH)
    result = pd.read_sql_query(sql, conn)
    conn.close()
    return result

result = run_sql(sql)  # sql is the generated query
display(result)
```

Amara points `DATABASE_PATH` at her own SQLite file, passes in the generated query, and looks over the rows that her notebook displays.